**`default_config` vs `configs` in a Managed Agents toolset entry: what's the difference?**

`default_config` sets a default for the toolset, while `configs` addresses individual tools by name. Both sit inside an `agent_toolset_20260401` entry in the agent's `tools` array in Claude Managed Agents (beta, header `managed-agents-2026-04-01`). The CreateAgent fragment below makes `auto` the default permission policy and switches off the two web tools:

```json
"tools": [
  {
    "type": "agent_toolset_20260401",
    "default_config": { "permission_policy": { "type": "auto" } },
    "configs": [
      { "name": "web_fetch", "enabled": false },
      { "name": "web_search", "enabled": false }
    ]
  }
]
```

`web_fetch` and `web_search` each get their own item in `configs`, so you can disable one by listing just that one. The `tools` array holds up to 256 entries.